**Q: Seat prices on the Claude Team plan for scientists? Monthly vs. annual?**

There are two seat types on the Claude Team plan for scientists, Anthropic's discounted Team subscription for verified academic and non-profit research groups. A Standard seat costs $0 per user per month. A Premium seat costs $15 per user per month, or $180 per user per year if you choose annual billing, which is the same total as twelve monthly payments. These discounted rates last for 12 months counted from when you sign up. Final pricing is confirmed after verification at sign up, and terms apply.